Three roster behaviors in Claude Managed Agents (beta) do not apply to one configured model: the coordinator does not see it through `list_agents`, cannot message it with `send_to_agent`, and the roster agents cannot ask it anything. Only the primary thread has access, whether or not a roster exists. A developer declares it in a separate `multiagent` member and keeps it out of both `subagents.predefined_agents` and `workflows.predefined_agents`. The model with this position is the advisor, consulted during a turn for strategic guidance.